# Two engineers discuss a slow tutoring chat on the Claude API

"Students say the tutor hesitates longer as a session goes on," Priya said. "They mean the gap before the reply starts."

"Then the number to watch is time to first token, TTFT," Marco answered. "Any input token that isn't served from the prompt cache adds to it, on each call that sends that token. How much of the history is uncached?"

"I'll check usage. Does a smaller prompt always help latency?"

"It helps when the first token is the wait people care about, as it is for your students. If they cared about the finished result of a long task, most of the time would usually go to writing output, and a shorter prompt would mainly lower cost."

Priya asked how to shrink a conversation that was already long.

"Context editing. It clears older content on the server. The catch is that every clear restarts the prompt cache at that point."

"So frequent small clears are a poor idea."

"Right. Remove enough in one go that the restart pays for itself. Then check recall on your eval, because the tutor may need something that a student said early on."

"I also wanted to cut unused text from `system` and drop two entries from `tools`."

"Those are input reductions too, but time them differently," Marco said. "Edits to `system` or `tools` should happen between conversations. Ship them for new sessions, and don't swap them in halfway through a lesson."